A beta header is Claude Platform's mechanism for early access. It lets a developer use experimental features and new model capabilities that have not yet become part of the standard API. One concrete case is `managed-agents-2026-04-01`, the required header for cloud sandboxes in Claude Managed Agents, which are the isolated containers where agent sessions run and which are in beta on every supported model.